To get monthly Anthropic API credits through a Claude subscription, link a Claude Console organization to the plan. Three plans include such credits: Max, Ultra, and Team. The linking step is how the credits are claimed, and it matters because API usage has its own billing, separate from what a person pays for Claude.